**Questions newcomers ask about running Claude Managed Agents themselves**

*What does Claude Managed Agents do?*
It runs Claude as an autonomous agent. A developer defines an agent, starts a session, and trades events with that agent while the work is in progress.

*What does "self-hosted Claude Managed Agents" add to that?*
It puts Managed Agents on infrastructure that you control, which can be a cloud account or an on-premise data center. You host two things. One is the service, meaning the API, the agent loop, and the storage for agents, sessions, and session history. The other is the sandboxes, the isolated workspaces where the agent's tools run. The model runs at Anthropic or at a provider of your choice.

*How do we get it?*
Access is by request, through your Anthropic account team.

*Should we build something on Anthropic's hosted service first?*
That isn't required. A team with no history on the hosted service can begin with the self-hosted option.

*Does our own server need a special client?*
No. Your server exposes the same API as the service that Anthropic runs, so the SDK and the `ant` CLI both work against it. The general Managed Agents documentation also describes your server, with exceptions.

*What kind of exceptions?*
Certain features are available only on the hosted service. Compare the features you depend on with the differences from the hosted service before committing.

*Will Anthropic keep our server up to date?*
No. You install each release yourself. Operating and securing the server, its database, and the sandboxes also falls to you.